**Can I keep `{"type": "coordinator", "agents": [...]}` and add workflow runs on top of it?**

That type can't start them. In Claude Managed Agents (beta), `coordinator` is the older form of the `multiagent` field, and its only ability is delegating to the agents it lists. A workflow run, the server's background execution of an agent-written program that runs many agents in phases, requires the `multiagent_20261001` type.

Move the agent with a single `agents.update()` that carries the whole new block: the old `agents` entries go under `subagents.predefined_agents`, and `workflows` is `{"type": "enabled"}`. Include a `system` prompt line saying when to start a run, and budget the sessions.

Amazon Bedrock is the exception. Its `multiagent` field takes only `coordinator`, so the move isn't possible there.